**Can I decide myself what happens when old thinking blocks no longer match, rather than leaving it up to the model?**

Set `prefix_mismatch_behavior`. On Claude models with preserved thinking, such as Claude Opus 5.6, it picks the outcome when a thinking block fails the prefix check, the test that `system`, `tools`, and earlier messages are unchanged. Unset, the result depends on the model you call. `"error"` gives a 400 error, and `"drop_block"` drops the invalid blocks.

The setting needs the beta header `thinking-binding-controls-2026-08-01`. Java and PHP spell it `prefixMismatchBehavior`; C# and Go spell it `PrefixMismatchBehavior`. In Python:

```python
client = anthropic.Anthropic()

response = client.beta.messages.create(
    model="claude-opus-5-6",
    max_tokens=16000,
    thinking={
        "type": "adaptive",
        "block_binding": {"prefix_mismatch_behavior": "error"},
    },
    messages=[{"role": "user", "content": "Is 1071 divisible by 21?"}],
    betas=["thinking-binding-controls-2026-08-01"],
)
```